A freelance developer named Tomás posted the same security question about his Model Context Protocol (MCP) server in three different chat channels, hoping that one of them was the right audience. Each reply pointed him somewhere else.

Sorting out such questions is part of the job of the MCP Security Interest Group. Its triage and routing work consists of receiving security topics raised on Discord or GitHub and handing each one to the group that owns it. Owners include the Auth IG (Authorization Interest Group), the Transports WG (Working Group), the Registry WG, the Tool Annotations IG and the SDK maintainers. Tomás can bring the question once to `#security-ig` on the MCP Contributors Discord. He can also add it to the agenda of the monthly 45-minute forum call, where topics on the published agenda are triaged and routed.